`SELF_HOSTED_AGENT_PROXY_TLS_CERT_FILE` and `SELF_HOSTED_AGENT_PROXY_TLS_KEY_FILE` give Claude Code's self-hosted Agent Proxy the paths of its listener certificate and that certificate's private key. They don't apply behind a TLS terminator, meaning a load balancer or another proxy in front that terminates TLS, declared with `SELF_HOSTED_AGENT_PROXY_TLS_TERMINATED_IN_FRONT=true`. In that setup the proxy has no certificate or key of its own. Leave both variables out of the unit or the pod spec, because the proxy refuses to start if they remain.